Riders of a tram network tap a button and type a short remark. One pipeline at the transit agency runs on a Claude Haiku model and another on a Claude Sonnet model, and the developer wants both to return remarks in the same machine-readable shape.

Structured outputs on Claude Platform do this by making Claude's response follow a JSON schema sent with the request, provided that the model is a supported one. In the Haiku family there are two: `claude-haiku-5-5` and `claude-haiku-4-5-20251001`. In the Sonnet family there are four: `claude-sonnet-4-6`, `claude-sonnet-5`, `claude-sonnet-5-5` and `claude-sonnet-5-6`. He compares each pipeline's model ID against those six. In the Python SDK, the ID goes in the `model` argument of `client.messages.parse()`, and the shared Pydantic class goes in `output_format`.